An uncached Claude API request with 500 input tokens and 200 output tokens normally uses exactly 500 and 200 tokens of Priority Tier capacity (the legacy committed tokens per minute). Send it to a Claude 4.6 or later model with `inference_geo: "us"`, meaning US-only inference, and the drawdown becomes 550 and 220, matching the 1.1x price. Cache reads and writes also depart from 1 to 1. These conversions are called burndown rates, and they reflect each token type's relative pricing.